**Does upgrading to Claude Team change my organization ID?**

I'm partway through the Claude Team upgrade and see a "Keep your personal account separate" box. If I leave it unchecked, do I get a new org, and can I undo it later?

Seeing that checkbox means the default is an in-place upgrade: your existing organization becomes the Team organization and keeps the same organization ID. Some of your content carries over to the Team plan, though not everything migrates. Don't count on reversing it, because content that has been moved into an organization can't be moved back to a personal account. If you want your chats and projects to stay personal, check the box before completing the upgrade.